**When an MCP client must ignore an authorization error**

An error that comes back from the browser redirect may not be shown to the user or acted upon if it fails the issuer check. The client tests it exactly as it tests a redirect carrying an authorization code: against the `issuer` stored earlier from the authorization server's validated metadata. For Model Context Protocol (MCP, version 2026-07-28) clients in the HTTP OAuth flow, this test is `iss` validation, named for the RFC 9207 response parameter.